# Design note: one loader table for an analytics dashboard on the Anthropic TypeScript SDK

**Context.** An internal dashboard needs six panels: connectors, plugins, skills, artifacts, usage and cost. All six come from `client.beta.organization.analytics`, the beta organization analytics resource of the Anthropic TypeScript SDK.

**Observation.** Each analytics sub-resource has one method only, `list({ ...params })`. It always sends GET to a path under `/v1/organizations/analytics/` and always returns a page-cursor type (a type named `...PageCursor`). Because the call shape is uniform, the panels can be declared in one table.

```ts
const analytics = client.beta.organization.analytics;

// Each *Params variable holds the parameter object for that request.
const loaders = {
  connectors: () => analytics.connectors.list({ ...connectorParams }),
  plugins: () => analytics.plugins.list({ ...pluginParams }),
  skills: () => analytics.skills.list({ ...skillParams }),
  artifacts: () => analytics.artifacts.list({ ...artifactParams }),
  usage: () => analytics.usage.list({ ...usageParams }),
  cost: () => analytics.cost.list({ ...costParams }),
};
```

**Decision.** Share the loading code, but keep a separate renderer for each panel, since the six return types are distinct:

| Panel | GET path | Return type |
|---|---|---|
| Connectors | `/v1/organizations/analytics/connectors` | `BetaAnalyticsConnectorActivitiesPageCursor` |
| Plugins | `/v1/organizations/analytics/plugins` | `BetaAnalyticsPluginActivitiesPageCursor` |
| Skills | `/v1/organizations/analytics/skills` | `BetaAnalyticsSkillActivitiesPageCursor` |
| Artifacts | `/v1/organizations/analytics/artifacts` | `BetaAnalyticsArtifactActivitiesPageCursor` |
| Usage | `/v1/organizations/analytics/usage` | `BetaAnalyticsUsageItemsReportPageCursor` |
| Cost | `/v1/organizations/analytics/cost` | `BetaAnalyticsCostItemsReportPageCursor` |

**Naming caution.** The skills panel must call `analytics.skills.list`. The similarly named `client.skills.list({ ...params })` is a different method that sends GET `/v1/skills` and returns `SkillsPageCursor`. The type names also split into two families: connectors, plugins, skills and artifacts end in `ActivitiesPageCursor`, while usage and cost end in `ItemsReportPageCursor`.